**Our app built on the Claude API feels slow to users. Is there anything in Claude Code that helps track that down?**

Run `/claude-api latency-optimize`, a command that Claude Code 2.1.319 (November 6, 2026) added. It does two things: it finds the places where your Claude API code makes people wait, and it tries faster settings against your eval, meaning the evaluation you use to check your application's output. Type it at the Claude Code prompt:

```
/claude-api latency-optimize
```

To see whether your installation includes the command, run `claude --version` and check that you have 2.1.319 or later.